On Amazon Bedrock, `user_profile_id` is a top-level field in the request body, and it replaces the `anthropic-user-profile-id` header that the Claude API uses for end-customer attribution. Its value is the `uprof_` ID of a user profile:

```json
{ "user_profile_id": "uprof_..." }
```

The fragment shows only that field, which sits beside the request's other top-level fields. Send it solely to Bedrock models and endpoints that take it, since elsewhere it can return a 400. A successful Bedrock response doesn't confirm that the ID matches a profile.